**Background runs without direct delegation (Python SDK)**

Some agents should hand off work only by writing a program that runs many agents, and never by delegating individual tasks themselves. In the Claude Managed Agents beta, that takes one setting enabled and another explicitly disabled, since delegation is on unless you turn it off:

```python
agent = client.beta.agents.create(
    name="Document Reviewer",
    model="claude-opus-5-6",
    multiagent={
        "type": "multiagent_20261001",
        "workflows": {"type": "enabled"},
        "subagents": {"type": "disabled"},
    },
)
```

Here `workflows` enables dynamic workflows and `subagents` removes delegation. Drop the `subagents` line and the agent has both abilities. This configuration can't be used on Amazon Bedrock, which takes only the `coordinator` type.